The tl;dv connector for Claude links Claude to tl;dv, the AI notetaker and meeting recorder for Google Meet, Zoom and Microsoft Teams. Its listing describes the access as read access to material that tl;dv has already captured, namely meeting transcripts, AI notes, summaries and highlights. The scope takes in the user's own calls as well as calls shared across the user's team and company.